Getting hold of an AI Companion helper in the Zoom Meeting SDK for Windows takes two calls, each followed by a null check in the Zoom plugin's example from Anthropic's knowledge-work-plugins repository. The second call is the helper's own getter, made on the `IMeetingAICompanionController`. The first call produces that controller: `meetingService->GetMeetingAICompanionController()`. If the controller or the helper comes back null, the code returns early. The whole path therefore begins at `IMeetingService`.

```cpp
IMeetingAICompanionController* aiCtrl = meetingService->GetMeetingAICompanionController();
if (!aiCtrl) return;

IMeetingAICompanionQueryHelper* queryHelper = 
    aiCtrl->GetMeetingAICompanionQueryHelper();
if (!queryHelper) return;
```